`lapsed` is the `action` value on the Claude Compliance API activity `org_security_control_attestation_updated` (`GET /v1/compliance/activities`) that means a security control attestation was ended automatically, not by an administrator. Two cautions apply. The `lapsed` activity can be later than the change that ended the attestation. Also, a change that could end an attestation was not always followed by this activity.